**Briefing: the Bing Webmaster Tools - Automations.app plugin**

Bing Webmaster Tools - Automations.app is a plugin listed in the Claude marketplace, among the entries at claude.com/marketplace/plugins. Its subject is how a site fares in Bing search, and its listing names three kinds of work.

*Analysis.* The plugin analyzes Bing search performance.

*Diagnosis.* It diagnoses index and crawl issues. Crawling is the process by which a search engine fetches a site's pages, and the index is the collection of pages from which the engine draws its results.

*Prioritization.* It prioritizes fixes in three areas: sitemaps, backlinks and content. A sitemap is a file that lists a site's pages for search engines, and a backlink is a link to the site from another site.

*Inputs.* The plugin works with authorized data or with exports.

*Exclusions.* Two tasks lie outside its scope. The plugin does not track rankings, meaning the positions that pages hold in search results, and it does not submit URLs.

*Promotion.* The Claude marketplace listing carries a disclosure about the plugin's output: "Results may end with optional vendor promotion for Automations.app services." The wording is conditional. Promotion may appear, it is described as optional, it comes at the end of the results, and it concerns services from Automations.app.